A billing supervisor at a software company is asked what the testers will try to establish about sales and about the money that customers still owe. The audit-support skill in Anthropic's finance plugin contains a table of relevant assertions by account type, where assertions are the qualities of an account that SOX 404 scoping identifies and that controls are meant to protect from material misstatement. For revenue, the key assertions are occurrence, completeness, accuracy and cut-off. For accounts receivable, they are existence, valuation (allowance) and rights. The two lists share no item, so the supervisor should expect different questions on each account: four assertions for revenue and three for receivables, with receivables valuation tied to the allowance. The skill assists with SOX compliance workflows and does not provide audit or legal advice.